`basicConstraints=critical,CA:TRUE,pathlen:0` is one of the extensions in the OpenSSL 3 command that creates a certificate authority (CA) for one Claude Enterprise MCP tunnel, when you are replacing a CA and key that you supplied. Run it in a new, empty directory:

```bash
(umask 077; openssl req -x509 -newkey ec -pkeyopt ec_paramgen_curve:secp384r1 \
  -pkeyopt ec_param_enc:named_curve -nodes -sha384 -days 1825 -keyout ca.key -out ca.crt \
  -config <(printf '%s\n' '[req]' prompt=no distinguished_name=dn x509_extensions=ca \
    '[dn]' 'CN=MCP Tunnel CA' '[ca]' basicConstraints=critical,CA:TRUE,pathlen:0 \
    keyUsage=critical,keyCertSign,cRLSign subjectKeyIdentifier=hash))
```

It writes `ca.key` and `ca.crt`. The key moves to your secrets manager once the new server certificate has been checked and the proxy restarted or reloaded.